Claude Models on Google Cloud comes in two offerings that differ for Anthropic SDK OpenTelemetry tracing, the feature that emits spans for SDK requests. The Anthropic managed offering lists the Messages API and Managed Agents, while the Google managed offering lists just the Messages API. AWS shows the same split: Claude Platform on AWS lists both APIs, whereas Amazon Bedrock and Amazon Bedrock (bedrock-runtime) list the Messages API alone. Each listed API covers all models.